**First visit with an empty memory store**

A memory store in Claude Managed Agents (public beta) is a container of text files that an agent reads and writes across sessions, and on a customer's first visit it can be empty. In the Claude Cookbook example published April 24, 2026, where the model defaults to `claude-sonnet-4-6`, the agent checked the store with its bash tool and found nothing:

```bash
cat /mnt/memory/shopper-preferences 2>/dev/null || echo "No file found"
```

It then used its write tool to save the size, budget, material and color preferences the customer had stated.